Web search, web fetch, code execution and the other server tools of the Claude API can't be given sample calls, and neither can the wait tool or the `computer_toolset_20260801` and `browser_toolset_20260801` toolsets. A developer's own tools can, as can the remaining Anthropic-schema client tools, which the application executes. For those, example input objects added to the definition show Claude what a call looks like. The property that holds the objects is `input_examples`.